**Q: Am I right that the Slack × Claude Managed Agents quickstart has no database mapping sessions to Slack threads? How does it know where to reply?**

A: You're right. The bridge in `managed-agents/slack` of Anthropic's claude-quickstarts repository is stateless because the session's `metadata` holds all of its routing state. When it kicks off a session, it sets three keys:

```
metadata: {slack_channel, slack_thread_ts, slack_team}
```

Anthropic's idle webhook arrives later with only a session ID. The bridge retrieves that session, reads the keys back, and calls Slack's `chat.postMessage` on exactly the thread they identify. The route travels with the session, so the bridge itself doesn't need to store it.